**Q: For tool search in the Claude C# SDK, can I just write `new ToolSearchToolRegex20251119()` with nothing inside, like I do for the memory tool?**

Not for this one. `new MemoryTool20250818()` goes in with an empty constructor call, but `ToolSearchToolRegex20251119` needs its `Type` property set explicitly. The value comes from `ToolSearchToolRegex20251119Type`:

```csharp
Tools = [
    new ToolUnion(new ToolSearchToolRegex20251119
    {
        Type = ToolSearchToolRegex20251119Type.ToolSearchToolRegex20251119
    })
],
```

The repetition is correct: the member assigned to `Type` has the same name as the tool class. As with the memory tool, you wrap the instance in a `ToolUnion`. Tool search is non-beta, so the request goes through `client.Messages.*` with types from `Anthropic.Models.Messages`.